**Will an MCP tool hook prompt me to log in to the server?**

*My MCP server uses OAuth and shows as `cached` in Claude Code. I assumed the first hook call would connect it and pop up the sign-in. Right?*

Half right. A server with the `cached` status does connect at the moment an `mcp_tool` hook (a hook that calls a tool on a configured MCP server) calls its tool. But the hook never starts an OAuth flow, so no sign-in appears, and if the server isn't connected at that point, the hook fails. Authenticate the server from `/mcp` first, before you depend on the hook.